If Claude reasoned for 3,000 tokens on the first turn of a Claude API conversation and the response showed a brief summary, the second turn can be charged 3,000 input tokens for that reasoning. The charge follows the complete thinking and ignores the summary's length. It applies to a thinking block that remains in the context, and which models keep earlier thinking blocks varies. Blocks that the API strips or drops are not billed.